**Q: Our setup doesn't have the Learning Commons Knowledge Graph connected. Does the `k12-lesson-differentiation` skill still produce tiered lessons, and would a teacher be able to tell?**

It still works, and the teacher plan says how it was made. Anthropic's skill tells Claude to proceed from best knowledge and to add a footer to the teacher plan. The ELA footer reads: "Generated without the Learning Commons KG. Standard text, prerequisite grounding, and learning components reflect general best practice." The science footer reads: "Generated without the Learning Commons KG. PE grounding, OpenSciEd alignment, and progression reflect general best practice." In these footers, KG stands for Knowledge Graph and PE for Performance Expectation.